**I'm new to these reports. If a machine is missing from the export, wouldn't it show red at 0%? And is the map showing what's happening now?**

Neither. Both are errors that the floor view, the floor schematic in Claude for Manufacturing's daily-production-report skill, is designed to prevent. A machine with no export row drawn red at 0% OEE (overall equipment effectiveness) would be read by a meeting as a breakdown, so such a machine appears in neutral grey as *no data* and is excluded from every average.

The other error is a schematic that looks live but is a day old. The schematic sits below the freshness banner and carries its own line: *"State as of the last export, [timestamp]. Not live."*